One million input tokens plus one million output tokens, processed asynchronously at half price, cost $1 and $5 on Claude Sonnet 5.6, 5.5 or 5, and $1.50 and $7.50 on Sonnet 4.6. Claude Haiku 4.5 charges $0.50 and $2.50. Claude Opus 5.6 and 5.5 charge $2 and $10, below the $2.50 and $12.50 of Opus 5, 4.8, 4.7, 4.6 and 4.5. Claude Fable 5.2 and Mythos 5.2 charge $4 and $20, while versions 5.1 and 5 of Fable and Mythos charge $5 and $25. Mythos availability is limited. These are Batch API prices.